**Is `modernize-status` safe to run at any time? I assume it's purely read-only.**

Almost. The `modernize-status` command in Anthropic's Code Modernization plugin for Claude Code inspects and never modifies anything, with one exception: it refreshes the report page at `analysis/$system/REPORT.html`, where `$system` is the name of the system being modernized. It does that by running:

```
python3 "${CLAUDE_PLUGIN_ROOT}/scripts/build_report.py" $system
```

The refresh is treated as a convenience. If the script fails, or `python3` is missing from the machine, the command tells Claude to say so in one line and carry on with the rest of the status report.